**Testing MCP prompts from the command line**

After adding prompt listing and retrieval to the MCP client built in Claude Academy's Introduction to Model Context Protocol course, a developer can try the prompts in the course's example CLI. The server's prompts are offered as commands, and picking "format" brings up a dropdown of documents: `deposition.md`, `report.pdf`, `financials.docx`, `outlook.pdf`, `plan.md` and `spec.txt`. A completed command reads `/format plan.md`. The key that reveals the list of prompt commands is the slash (`/`).